Rosa runs a small bakery and has started asking Claude for supplier emails and recipe scaling. She copies whatever comes back without a second look, and she has begun to wonder whether she should be checking it and what checking would even involve.

The skill she is missing is called Discernment. In the AI Fluency framework, taught in Claude Academy's AI Fluency Framework Foundations course, Discernment is the competency of thoughtfully evaluating three things: what an AI produces, how it produces it, and how it behaves.

For Rosa, that means reading the scaled recipe to see whether the quantities are right, looking at the reasoning Claude used to reach them, and noticing whether Claude's conduct during the conversation served her needs.